**Test plan: fault injection for a Claude app eval runner**

A runner that grades a Claude app against a set of inputs can be checked by breaking it on purpose. In the four tests below, a "rep" is one repetition of a case, and `results.jsonl` is the file of scored rows.

**Test 1: kill the process halfway.** Stop the runner after some cases have completed. Those cases should already be on disk, because each row is written at the moment its case finishes. An empty file points to a single batch write at the end, which loses all finished work in a crash.

**Test 2: restart it, then restart it again.** Resume must be idempotent on the (case, rep) key. The runner should skip exactly the rows that exist and nothing else. Fail the test if a duplicate-rep row appears whose score came from one call and whose transcript came from another.

**Test 3: simulate a stream that never ends.** Stub the app so that the streaming connection hangs while it keeps emitting keepalives. A timer based on inactivity may never fire in this situation. The runner should instead hit a hard wall-clock ceiling on the case's total time, regardless of stream liveness, then fail the case and record a timeout, not a zero.

**Test 4: compare a refusal with a harness error.** A refusal is a graded outcome, so its failure class should appear in `grade` or in the row's `meta`. A harness failure can go to an errors sidecar file, and it must not occupy the (case, rep) slot in `results.jsonl`. Resume once more and confirm that the errored case runs again; a row in that slot would cause it to be skipped forever.